A junior researcher writing a weekly market note has plenty of figures on commercial mortgage performance but struggles to say what they mean. Her editor also asks her to tie any interpretation to a published view.

The knowledge layer of TreppMCP addresses this gap. TreppMCP is Trepp's connector on the Claude marketplace, and its knowledge layer provides Trepp's research, market commentary and methodology, which Trepp calls "the context behind the numbers." Trepp says this material lets an AI interpret data the way the market does and point back to Trepp's published perspective. The first part speaks to the researcher's trouble with interpretation, and the second speaks to her editor's request. With TreppMCP connected, she has Trepp's commentary and methodology available next to the figures themselves.